A document that presents context and goals, a high-level design with diagrams, key decisions and trade-offs, and data flow and integration points matches the outline of an architecture doc. That four-item outline appears among the document types in the `documentation` skill, which is part of the Engineering plugin in anthropics/knowledge-work-plugins.